**Q: Tried to connect Microsoft 365 in Claude and got this. What now?**

```
Your Microsoft Entra admin needs to grant consent for Microsoft 365.
```

This message means that Claude's Microsoft 365 connector hasn't been approved in Microsoft Entra for your Microsoft organization. Ask a Microsoft Entra administrator to approve the connector there. After they approve it, connect again from the Connectors directory at https://claude.ai/customize/connectors.

For work or school accounts, approval by a Microsoft Entra Global Administrator is required on every Claude plan: Free, Pro, Max, Ultra, Team, and Enterprise. You'll know the second attempt succeeded when Microsoft 365 shows in the list of your connectors with no **Connect** button.